An event planner asks a Ruby chatbot a question that needs two lookups, where the second depends on the result of the first. Her developer, Aisha, wonders how the program knows when the work is finished. The Ruby client from the Model Context Protocol (MCP) "Build an MCP client" tutorial handles this with a loop. Claude chooses tools, the client executes them through the MCP server, and the results go back to Claude with the tools attached again.

That cycle repeats until one of two things happens. Either Claude answers without requesting a tool call, or the number of rounds reaches the constant `MAX_TOOL_TURNS`. The natural language response is then displayed to the user. If the cap is hit while Claude is still asking for tools, the client shows the text collected so far along with `[Stopped after 10 tool-use turns]`.